**All I saved was the session ID. How do I replace the GitHub token on the repository mounted in that Managed Agents session, from PHP?**

The session ID is enough. In Claude Managed Agents, a mounted repository is a session resource with its own ID, so list the session's resources to find it and then update that resource. With the Anthropic PHP SDK:

```php
$listed = $client->beta->sessions->resources->list($session->id);
$repoResourceId = $listed->data[0]->id;

$client->beta->sessions->resources->update(
    $repoResourceId,
    sessionID: $session->id,
    authorizationToken: 'ghp_your_new_github_token',
);
```

This snippet takes the first listed resource, so check each entry's `type` when the session has several. Watch the spelling too: `update` takes the camelCase named argument `authorizationToken`, whereas the `resources` array at session creation uses the snake_case key `authorization_token`.